A product owner skims the rotation's report to learn what happened to shoppers last week, and has little use for a diary of what the responder did hour by hour. The handoff report template of the `oncall-handoff` skill, part of the claude-tag-oncall plugin in anthropics/claude-tag-plugins, has a writing rule about grammatical subjects: "The system and the customer are the subjects of sentences; the oncall engineer is not." A sentence therefore opens with the service that failed or the customers who were affected, and not with the person holding the pager. The incident block follows the same line. Its "What happened" entry is one plain-words sentence on what the service does and what actually happened, placed before any metric or monitor name. The outgoing and incoming oncall are still named in the report's header.